**Who decides whether a custom tool call runs?**

A custom tool call in Claude Managed Agents can be vetted by the server or by you, and your application is responsible for executing only what was allowed. Server-side checking is the `auto` policy, and approving each call yourself is the `always_ask` policy. Both arrived on December 9, 2026. Tools left without any policy started reading as `always_allow` in API responses from that date, which is why an older `ant` CLI needs an update ahead of running `ant apply` again. The feature is called permission policies.